**What `exportEnabled` puts in a Claude Desktop export**

`claudeAiImport` with `exportEnabled` produced a larger export from Claude Desktop v4.23118.0 (2026-11-05) onward. The release added attached files, projects and their files, memory, scheduled tasks, saved skills, uploaded plugins, some app preferences and local MCP (Model Context Protocol) servers. Any passwords or API keys inside those items are included in the export. Sign-ins are left out, and so are the variable values of the servers.